**Claude Tag setting: `environment_id`**

`environment_id` tells Claude Tag which environment Claude's sessions run in. The string is 1 to 64 characters long and takes one of two forms. An identifier starting with `env_` names an active environment of the organization. An identifier starting with `ccpool_` names a self-hosted runner pool of the organization that every member may use. Null clears the setting. The Claude API's beta Set Up Slack Channel request takes it in `settings`; the value below is a placeholder.

```json
{
  "slack": {"channel_id": "C0456EFGH", "workspace_id": "T0123ABCD"},
  "settings": {"environment_id": "env_..."}
}
```